Defining an industry and its size, mapping the competitors, estimating the addressable market and assessing the forces at work in the industry take up pages 26-31 of an equity research initiation report. The matching headings are Industry Definition & Market Size, Competitive Landscape, Total Addressable Market and Industry Dynamics. Together they form the Industry Overview in the report template of the initiating-coverage skill, which Anthropic publishes in the equity-research plugin of its anthropics/financial-services repository.